Two things are needed for a morning report to appear on schedule: something must wake a Claude session at regular times, and the run it starts must be safe with nobody watching. The host supplies the first, the trigger. The second, a run that poses no questions, can be repeated without duplicating its output, and states its gaps instead of stalling, is what Anthropic's Claude for Manufacturing plugin supplies. Its scheduling document says neither half is optional.